A junior analyst at a bike-share operator has been asked why weekend rides fell, and to show the answer in charts. The trip records are in BigQuery, her SQL is rusty, and she does not want to circulate a result with a mistake in it.

The data plugin in Anthropic's anthropics/knowledge-work-plugins repository queries, visualizes and interprets datasets. It writes SQL, runs statistical analysis, builds dashboards and validates work before it is shared, which covers each of her steps.

Connectors wire Claude to external tools via MCP servers, and the data plugin has them for Snowflake, Databricks, BigQuery, Definite, Hex, Amplitude and Jira. She installs the plugin in Claude Cowork from claude.com/plugins, and it is also compatible with Claude Code. Once it is installed, the slash command `/data:write-query` is available in her session.